The Artifacts tab in Claude is one of two starting points for making an artifact, which is anything Claude makes for a user, such as a deck, document or dashboard. The other way is to ask for one in any conversation with Claude. The tab also serves as storage, since everything the user has made is saved there.